**Q: Where did "Edit automatically" go in Claude Code for VS Code? Effort has vanished from the mode menu too. And does plan mode still need to be set again after I reload?**

Version 2.1.335 of the Claude Code VS Code extension (December 3, 2026) accounts for all three.

"Edit automatically" was renamed "Accept edits", matching the name in Desktop and the terminal.

In the new look, the interface controlled by the `claudeCode.newLook` setting, the mode menu was changed to list only modes. Effort and Ultracode are in the model menu and the `/` menu.

Plan mode began to persist as well. A session that you put in plan mode reopens in plan mode after a reload, after a restart, or when opened from session history.